**Q: I saw something called Codacy in the Claude marketplace. What is it for?**

Codacy is a plugin for Claude Code, listed in the Claude marketplace at claude.com/marketplace/plugins/codacy. The listing sums it up in one line: "Codacy skills for Claude Code: query issues, enrich code reviews, and configure Codacy for your project." That covers three kinds of work. You can look up issues that Codacy reports, add Codacy data to pull request reviews, and set up or tune the Codacy configuration for a project. The plugin delivers these as skills with names such as codacy-cloud-cli, codacy-code-review and configure-codacy, and the listing has an "Add to Claude" link.